**Error handling in plugin-dev's command-development skill**

The error handling pattern in the command-development skill of the plugin-dev plugin runs a script from a Claude Code slash command with a fallback marker that is echoed on failure:

```markdown
---
description: Build with error handling
allowed-tools: Bash(*)
---

Execute build: !`bash ${CLAUDE_PLUGIN_ROOT}/scripts/build.sh 2>&1 || echo "BUILD_FAILED"`

If build succeeded:
Report success and output location
If build failed:
Analyze error output
Suggest likely causes
Provide troubleshooting steps
```

The `!` with backticks executes bash inline, and `${CLAUDE_PLUGIN_ROOT}` resolves to the plugin's absolute path.